**Someone mentioned "Legacy ZDR" as a requirement for checking our customers' eligibility. Does every platform need it?**

It's a conditional requirement. Legacy ZDR is a prerequisite for the end-customer eligibility check for zero data retention (ZDR) if you separate traffic by workspace. That matters because a platform offering ZDR to its customers has to separate eligible traffic from other traffic after the check, so decide how you'll do that before you begin. If workspaces are your dividing line and you don't have Legacy ZDR, or you aren't sure whether you have it, consult Anthropic's guidance titled "If you don't have Legacy ZDR." The eligibility check itself applies to certain models only.